**Q: Are Claude Code hooks just shell scripts? I'd like to trigger a web request whenever Claude edits a file, and I thought I'd have to wrap it in bash.**

Shell commands are only one option. A hook in Claude Code is something that runs automatically at a given point in the lifecycle, and "after every file edit" is a typical example of such a point. The thing it runs can be any of five kinds:

- a shell command
- an HTTP request
- an MCP tool call
- a prompt to a model
- a subagent

Since an HTTP request is on that list, your web request can be the hook itself, with no bash wrapper around it.